# The `read:analytics` scope for plugin analytics

`read:analytics` is the scope an API key must have to authenticate a request to the Analytics API's plugin endpoint, which is available on the Enterprise plan and reports plugin installs and invocations across Claude Code and Cowork. A key with this scope is created by a Primary Owner. The endpoint it authenticates is the following:

```text
GET /v1/organizations/analytics/plugins
```